A graduate student named Tomás tries to apply a discount to Claude while finishing his thesis, and the screen answers: "This promotion is not available for your account." He retypes the code twice, assuming a typo, then tries again the next morning.

Retyping will not help, because the message is about eligibility. In Claude, "This promotion is not available for your account" means the user is ineligible for one of two reasons: they are an active paid subscriber right now, or they have been a paid subscriber in the past. Claude coupons and promotions are generally only available to users trying a paid plan for the first time. Tomás can work out the cause by asking himself two questions: is he paying for Claude at present, and did he ever pay for it before? A yes to either one explains the error.